Declan, a technical writer, keeps skills on claude.ai that sync to Claude Code on his laptop. One of them has a line starting with `!` to run a command and an `@` reference meant to pull in a file. After an update, neither line does anything, and his own local command with the same name works again.

Claude Code 2.1.228 hardened skills synced from claude.ai in three ways:

- They no longer shadow local commands or MCP prompts, so a synced skill does not hide one with the same name.
- Their descriptions are sanitized and labeled.
- On the user's machine, their bodies don't run `!` commands or expand `@` files.

Declan's skill is behaving as the release intended. A skill that syncs from claude.ai cannot depend on `!` commands or `@` expansion on his machine.